**Is it right that Scribd had a direct Slack line for questions while building its Claude metadata system?**

That's correct. Steve Neola, Senior Director of Product at Scribd, described the support from Anthropic in the case study Anthropic published on Scribd, Inc. "The support interaction was really impressive," he said. "We had a Slack channel where we could ask questions in real time and get feedback, which enabled faster turnarounds and implementation efficiency." The case study mentions this support as something Scribd, Inc. appreciated alongside the quality, cost-effectiveness and scalability that led it to choose Claude.